Social Studies standards are never filed under `Multi-State` in the Learning Commons Knowledge Graph; they exist only under an individual U.S. state. A lookup for the subject therefore has to name the state, by passing `jurisdiction="<state>"` together with `academicSubject="Social Studies"` to the tool `find_standard_statement`. That requirement on Claude is written into `k12-lesson-plan-creation`, a skill in Anthropic's k12-teacher-skills repository.